Dividing character counts by a guessed number is how a recipe-scaling app currently estimates how many tokens each Claude call uses. The guess is unnecessary, because the Claude Messages API returns the counts. A non-streaming response has a `usage` object with `input_tokens` and `output_tokens`. After a cURL call to `claude-opus-5-6` has been captured in `$response`, the JSON tool `jq` reads both:

```bash
input_tokens=$(echo "$response" | jq -r '.usage.input_tokens')
output_tokens=$(echo "$response" | jq -r '.usage.output_tokens')
```

The app's live cooking mode sends `"stream": true` and receives Server-Sent Events, so it has no single JSON body to query. There the output count rides on the `message_delta` event near the end of the stream:

```
event: message_delta
data: {"type":"message_delta","delta":{"stop_reason":"end_turn"},"usage":{"output_tokens":12}}
```

The logger for that mode reads `usage.output_tokens` from this event's data.